Thirty-nine prices and one question is the intended result when a 40-line request for quote (RFQ) arrives with a single underspecified item. A line missing its quantity or its material cannot be priced, but that gap should not stop the whole quote, so every complete line still gets a price while each blocked line is named along with the reason. This instruction to Claude appears in Step 1, loading the intake form, of quote-build, the quoting skill in the Claude for Manufacturing plugin from Anthropic.